**Q: My understanding is that the Keyword Research for Etsy plugin always shows search and competition numbers with its keyword ideas. Is that correct?**

No, the numbers come with a condition. In the Keyword Research for Etsy plugin from the Claude marketplace, keyword ideas come from the `find-keywords` skill, which finds Etsy keywords and tag ideas for a product. Its description says that it gives estimated searches and competing listings when the user is signed in, so sign in if you want those figures alongside the ideas. The skill is intended for research, either before a seller writes a listing or without writing a listing at all, such as when a seller simply asks for keyword ideas.